An irrigation-planning service sticks to a single model that its server release already knows. Reviewing the AWS permissions for its self-hosted Claude Managed Agents server on Amazon Bedrock, the developer asks why two of them apply to every resource and whether they can be dropped.

Those two are `bedrock:ListFoundationModels` and `bedrock:ListInferenceProfiles` on resource `*`. The server uses them to read Amazon Bedrock's model lists, so that agents can use a model that's newer than the server's release. To skip reading the lists, set `inference.list_models` to `false` in the settings file:

```yaml
inference:
  provider: bedrock
  region: us-east-1
  list_models: false
```

That suits this service. A team that wants its agents to pick up newer models keeps the listing and grants both permissions. Either way, the signing identity still needs `bedrock:InvokeModel` and `bedrock:InvokeModelWithResponseStream` on the models and inference profiles that it uses.